**`anthropic-version` and `anthropic-workspace-id` headers on List Skills (Claude API)**

`anthropic-version` and `anthropic-workspace-id` are the two headers that the Claude API's List Skills endpoint, `GET /v1/skills`, accepts as optional strings. A typical direct call to `api.anthropic.com` sends `anthropic-version: 2026-10-21`. The example call on Claude Platform on AWS sends both headers, filling `anthropic-workspace-id` from the environment variable `ANTHROPIC_AWS_WORKSPACE_ID`.

```bash
-H 'anthropic-version: 2026-10-21'
-H "anthropic-workspace-id: $ANTHROPIC_AWS_WORKSPACE_ID"
```